**Answering "what will this cost me?" without guessing**

Someone about to improve their Claude API app round by round wants a price first. A guess is not an acceptable reply. Start with measured tokens, totalled over every eval case, and apply per-token prices to learn what a single pass with a single rep costs. Run a real pass against the clock to learn its duration. Finally, include a rough amount for each round's analysis turns, which usually come to little beside the eval. Together these four steps form the cost estimate for an eval hill-climb loop.